**Fixing an empty terminal pane in a Claude Code mod**

A Claude Code mod's pane that shows a picture in the Desktop app and the VS Code extension but comes up blank in the terminal may be returning nothing except an `Svg` element. To give terminal users content, the mod returns another tree of elements there, for instance a `Text` or a `Raster` grid of colored character cells. It decides which tree to return by looking at `e.surface` on the event `e` that its `ui.render` hook receives.